# Architecture decision record: one analytics backend for two kinds of customer

**Context.** Our spend-reporting tool has Claude Enterprise customers and is adding customers with Claude Console organizations. The Enterprise connector calls four reports of the Claude Enterprise Analytics API, all under `/v1/organizations/analytics/`: `usage_report`, `cost_report`, `user_usage_report` and `user_cost_report`.

**Decision.** New work targets `/analytics/usage` and `/analytics/cost`, the two endpoints of the Usage and Cost Analytics API.

**Reasons.**

- These endpoints serve both organization types, so one connector covers every customer. Extending the Enterprise reports would leave us with a second integration for Console organizations.
- Customers have asked for chargeback by project. The newer endpoints break usage and cost down by claude.ai project and project tag, provided the Enterprise organization has access to project tags.

**What we reuse.** Enterprise customers keep the key that they already gave us. Our cursor handling stays valid, and requests fall under the same organization-level rate limit. The date logic survives too, because the earliest date, the 456-day lookback and the 31-day span per request match the older reports. The metric and amount fields, the fields of a user `actor` and the `data_refreshed_at` timestamp also carry over.

**What we add.** The API is in beta, and each request needs one header that the Enterprise connector doesn't send today:

```
anthropic-beta: analytics-usage-cost-2026-08-24
```

**Risks.** We are taking a dependency on a beta API. The four Enterprise reports are legacy but remain supported, so the existing connector can keep running while customers are moved over one at a time.